An online auction house wants to post a maintenance notice for its lot-description agents, and the draft covers only the minutes when Helm runs. That estimate is too narrow for self-hosted Claude Managed Agents on Google Kubernetes Engine (GKE).

When sandboxes move from the Agent Sandbox `v1alpha1` API to `v1beta1`, they can stop working from the GKE cluster upgrade onward, and the risk lasts until the whole move ends. The notice should span that entire stretch.

Three preparations apply. Rehearse the move on a staging cluster first. Run the real one while few sessions are running, which for this company means well away from closing bids. Turn off any automated sync, such as Argo CD's, and leave it off until the source it syncs from matches the changes made during the move.